**My PostToolUse hook returns `updatedMCPToolOutput`. Can I use the same field for Bash and other non-MCP tools?**

No, `updatedMCPToolOutput` works for MCP tools only. Prefer `updatedToolOutput`, which works for all tools.

In the Python Agent SDK, a `PostToolUse` hook's event-specific output goes under the `hookSpecificOutput` key and has the type `PostToolUseHookSpecificOutput`. It requires `hookEventName` set to `"PostToolUse"` and accepts three optional fields: `additionalContext` (a string), `updatedToolOutput` and `updatedMCPToolOutput` (both typed `Any`).

```python
class PostToolUseHookSpecificOutput(TypedDict):
    hookEventName: Literal["PostToolUse"]
    additionalContext: NotRequired[str]
    updatedToolOutput: NotRequired[Any]
    updatedMCPToolOutput: NotRequired[Any]  # MCP tools only
```

Switching to `updatedToolOutput` lets one hook use the same field for MCP and non-MCP tools.